**How to map the Files API onto your own HTTP client for Claude Managed Agents**

A service that talks to the Files API over REST needs five routes. The steps below give each method and path, with the TypeScript SDK call (under `client.beta.files`) as a point of comparison.

1. **Route uploads and listings to one path.** Both use `/v1/files`. Send `POST` to upload, as `upload({ file })` does, and `GET` to list, as `list(...)` does.

2. **Give account listings and session listings different function names.** `GET /v1/files?scope_id=...` returns the files that a given session wrote to `/mnt/session/outputs/`. A bare `GET /v1/files` returns all files uploaded to the account. Because the parameter is optional, a wrapper that drops an empty `scope_id` would hand the account-wide list to a caller who asked for one session's output. The SDK's scoped call also names a beta: `list({ scope_id, betas: ["managed-agents-2026-04-01"] })`.

3. **Keep describing a file apart from fetching it.** `GET /v1/files/{id}` yields metadata and corresponds to `retrieveMetadata(id)`. The file itself is at `GET /v1/files/{id}/content`, which corresponds to `download(id)`; in the SDK that call returns a `Response`.

4. **Require an ID for removal.** `DELETE /v1/files/{id}` matches `delete(id)`. It shares its path with the metadata route, so only the HTTP method distinguishes them.

The finished routing table:

```
POST    /v1/files                  upload
GET     /v1/files?scope_id=...     list one session's outputs
GET     /v1/files/{id}             metadata
GET     /v1/files/{id}/content     download
DELETE  /v1/files/{id}             delete
```